**Q: If my company signs up with Presien, what do we get to start working with Claude on our own sites?**

A: Presien provides end users with starter instructions and pre-built Skills, which they add to their own Claude Project connected to Presien's MCP server. Those using /loop, Presien's agentic intelligence platform for construction and mining worksite data, also get pre-built agents. Interactions are contextualized to the customer's business: its fleet, sites and risk thresholds. Presien uses Skills to package repeatable workflows. CEO Mark Richards said: "Skills let us build repeatable workflows, like generating a branded safety report or drafting a site escalation, that anyone on the team can trigger in seconds."